# Linting Claude eval files in Python before opening the report

A short script can catch format mistakes in the output of a runner that follows the `/claude-api build-eval` layout. This one checks three things: trace roles, grade shape and metric label length.

```python
import json, pathlib

ROLES = {"system", "user", "assistant", "tool_call", "tool_result"}
METRIC_IDS = {"precision", "recall", "specificity"}  # as declared in _state.json

def lint(flow_dir):
    flow = pathlib.Path(flow_dir)
    for m in json.loads((flow / "_state.json").read_text())["metrics"]:
        assert len(m["label"]) <= 14, m["label"]

    run = flow / "baseline"
    for line in (run / "results.jsonl").read_text().splitlines():
        row = json.loads(line)
        grade = row["grade"]
        assert isinstance(grade, dict) and METRIC_IDS <= grade.keys(), row["prompt_id"]

    for path in (run / "traces").glob("*_rep*.json"):
        for turn in json.loads(path.read_text()):
            assert turn["role"] in ROLES, path
            if turn["role"] == "tool_call":
                assert "name" in turn, path
```

**Labels.** The full viewer's legend is narrow and shortens anything past 14 characters with an ellipsis. Units, qualifiers and definitions go in `metrics.md`.

**Grades.** The report adapter reads scores from `grade` alone. A bool or a number is valid in general, but this eval declares three metrics, so the `{metric_id: number}` dict is required and each case must fill every id. A bare bool or number would turn all metric columns into dashes. Judge rubric text may sit beside the grade as `explanation: {metric_id: str}`.

**Traces.** Each `traces/<id>_rep<k>.json` file lists one case's turns as `{role, content, thinking?, name?, attachments?}`, limited to the five roles in `ROLES`. A turn with the role `thinking` fails the check, as it should: extended thinking is an optional `thinking` field on the `assistant` or `tool_call` turn it preceded. A tool call is a separate turn with a `name` and its pretty-printed arguments in `content`, and the tool's output is a separate `tool_result` turn.